**The 15-minute publish-ahead rule**

The 15-minute publish-ahead rule keeps Workload Identity Federation exchanges on Claude Platform working through a key rotation. Add the new signing key to the issuer's JWKS (its public key set) at least 15 minutes before the identity provider signs with it. Leave the replaced key in place until the tokens it signed have expired. Managed providers typically do this themselves. If you run your own issuer, such as self-managed Kubernetes, a SPIRE OIDC discovery provider, or an Okta custom authorization server with a configured rotation schedule, confirm that its policy publishes keys ahead of first use.